To see how one specific regulatory change compares with a team's policies, a user of Anthropic's regulatory-legal plugin (from the claude-for-legal repository) runs `/regulatory-legal:policy-diff [reg]`. The comparison is made against indexed policies, or against text the user pastes when the policy library has not been connected. For the broader question of what has newly appeared in the regulatory feeds, the skill that checks immediately and reports back is `/regulatory-legal:reg-feed-watcher`.